Priya is building a recipe assistant in Python, and her testers stare at a blank screen until the whole answer arrives. She wants words to appear while Claude writes them.

The Anthropic Python SDK has a streaming helper for this. `client.messages.stream()` returns a `MessageStreamManager`, a context manager that yields a `MessageStream`. That stream is iterable, emits events and accumulates messages as they come in.

```python
from anthropic import AsyncAnthropic

client = AsyncAnthropic()

async with client.messages.stream(
    max_tokens=1024,
    messages=[{"role": "user", "content": "Suggest a quick lentil soup."}],
    model="claude-sonnet-5-6",
) as stream:
    async for text in stream.text_stream:
        print(text, end="", flush=True)
    print()
```

Each piece of text prints as soon as it is received. If Priya's app doesn't use asyncio, the synchronous client offers the same interface with the `async` and `await` keywords removed.